The fine print under a shipping quote is too small to read in a full capture of the page, and Ivan, a logistics developer, needs his agent to see it clearly. The browser toolset in Anthropic's beta Messages API provides `zoom`, which returns a cropped screenshot of a viewport region, scaled up for closer inspection. It is useful for small icons, buttons or text. The `region` is an array of exactly four numbers, [x0, y0, x1, y1], and `tab_id` is optional. Those numbers use the same viewport-pixel space as a full screenshot, so Ivan can take positions from the full capture without converting them. For text lying between (400, 620) and (760, 700):

```json
{ "region": [400, 620, 760, 700] }
```